# Worked example: splitting one customer's usage with Linked billing

A developer's product uses Linked billing (beta, Claude API), which lets a customer pay for usage through their own Claude organization. Acme has linked. The back end sends the first four requests as the operator service account, the non-human account able to bill linked customers, and names Acme's user profile (the developer's record for Acme) in the `anthropic-user-profile-id` header.

**Request 1: Acme's regular work on `/v1/messages`.** The body includes the following, and the request carries the beta header `user-profiles-billing-2026-10-01`, which only requests that send `billing_policy` need.

```json
{
  "billing_policy": { "bill_to": "user_profile" }
}
```

Acme pays.

**Request 2: a feature the developer gives away.** The body has no `billing_policy`, so the developer pays and the beta header is unnecessary. Setting `bill_to` to `self` would also charge the developer, but that request would need the beta header.

**Request 3: a Message Batches job.** This endpoint can't bill a customer, so the developer sends the job as a request it pays for. The same handling applies to any customer whose organization can't be billed through Linked billing.

**Request 4: a later call like the first, which Anthropic can't bill to Acme.** The Claude API refuses it and does not charge the developer in Acme's place. The developer may send it again as a developer-paid request.

**Request 5: a call made with Acme's own OAuth access token.** The token counts as the operator service account, and it can bill Acme alone.